`load` is the required read method of a Claude Agent SDK `SessionStore`, the adapter that mirrors transcripts to external storage. The SDK calls it before the subprocess spawns, either when `resume` is set or when `continue: true` resolves the newest session in the store. It is also called once per session when listing falls back because `listSessionSummaries` is not implemented. For a session the store does not know, `load` returns `null` in TypeScript and `None` in Python.

```typescript
load(key: SessionKey): Promise<SessionStoreEntry[] | null>;
```